**Subagents get access to Skills just like the main agent does, correct?**

Correct, in Claude Code and the Agent SDK. Anthropic's March 5, 2026 guide "Skills explained" says that subagents there can access and use Skills just like the main agent. Subagents are self-contained agents with their own context and tool permissions, and Skills are folders of instructions, scripts and resources loaded when relevant. The guide illustrates this with two pairings. A python-developer subagent can use a pandas-analysis Skill to perform data transformations that follow your team's conventions, while a documentation-writer subagent uses a technical-writing skill to format API documentation consistently.